**Hi! I'm new to Claude Managed Agents. My project has its own linter script and I'd love for the agent to be able to ask for it. How do I tell the agent it exists, over raw HTTP?**

Declare it as a custom tool. In Managed Agents (beta header `managed-agents-2026-04-01`), you add an object to the `tools` array of `POST /v1/agents` with `"type": "custom"`, a `name`, a `description`, and an `input_schema` that describes the arguments in JSON Schema:

```json
{
  "type": "custom",
  "name": "run_linter",
  "description": "Run the project linter on a file",
  "input_schema": {
    "type": "object",
    "properties": {
      "file_path": { "type": "string", "description": "Path to lint" }
    },
    "required": ["file_path"]
  },
  "permission_policy": { "type": "auto" }
}
```

When the agent calls `run_linter` and the call is allowed, your code runs the linter and sends back a `user.custom_tool_result` event.